**Round four of edits on my deck. Do I need to restate the whole brief to Claude every time?**

No. A Claude conversation keeps its context through many rounds of feedback, so you can stay in the same conversation and point back to choices you already made. Short references are enough:

```
Use the same layout approach as the challenges slide.
```

```
Go back to the color we used before.
```

There is no need to start over or explain the client, the design or earlier decisions again. The conversation can run as long as the work requires, and building on it this way makes each iteration on the deck faster and more consistent with the ones before it.